**How to register a first AI system with `/ai-inventory`**

The `/ai-inventory` skill belongs to the ai-governance-legal plugin in Anthropic's claude-for-legal repository and keeps a per-system EU AI Act inventory. These steps cover a first entry.

1. **Finish setup.** The skill has Claude read `~/.claude/plugins/config/claude-for-legal/ai-governance-legal/CLAUDE.md` before anything else. If that config file is absent, or still contains `[PLACEHOLDER]` markers, Claude sends you to `/ai-governance-legal:cold-start-interview` first.

2. **Run the skill with `add`.** Records are kept in `~/.claude/plugins/config/claude-for-legal/ai-governance-legal/ai-systems.yaml`. You don't need to create it. When the first `add` runs and no file exists, Claude creates one holding an empty `systems:` list.

3. **Supply the five required fields.** Claude asks for them one at a time, or you can paste them in together:
   - `name`: a short label.
   - `owner`: the person or team accountable day to day.
   - `description`: one or two sentences on what the system does and against what data.
   - `status`: `planned`, `in_development`, `in_production` or `deprecated`.
   - `eu_nexus`: whether the system has a connection to the EU.

4. **Answer the nexus question with all three tests in mind.** The skill counts a system as having an EU nexus if it is deployed in the EU/EEA, offered to users there, or used to produce outputs that affect people there. Any one of these means EU AI Act analysis applies.

5. **Classify now or later.** Everything beyond the required fields can wait. To assign a role and risk tier afterward, run:

```
/ai-governance-legal:ai-inventory classify <id>
```

The `<id>` is the identifier the new record received, written as `sys-NNN`, where NNN is the next integer in the inventory file.